Task budgets on the Claude API are a beta feature. They carry a streaming requirement, and they are not available on every current Claude model. Check model availability before wiring them into an application. On a supported model, a task budget is a token budget that the model sees and paces itself against, which lowers cost per task; it is advisory and steers the model without stopping it.